**Avoiding two quotes for one job**

A plant can end up quoting one job twice, each time against different requirements, when a customer's revised RFQ is entered as a second inquiry. Anthropic's claude-for-manufacturing plugin guards against this in its intake form contract, which `customer-inquiry-intake` emits and `quote-build` consumes. A revision gets connected to the RFQ it replaces and is not duplicated. The field that makes the connection is `supersedes_rfq`.